A university student posts his first question in the Model Context Protocol (MCP) project's GitHub Discussions and gets an insulting reply. He wants to report it but does not know who deals with such reports or whether the details will be passed around.

Community Moderators handle this under SEP-2148, the MCP Contributor Ladder (created 2026-01-15, status Final). They monitor community channels such as Discord and GitHub Discussions for adherence to the Code of Conduct, and they handle incident reports, including initial triage and response. If the student's case proves serious or complex, the moderator escalates it to Core Maintainers. Moderators coordinate with one another so that enforcement is consistent, and they document their moderation actions while keeping incident details confidential. They also help maintain a welcoming and inclusive environment. SEP-2148 is a historical record of the design as accepted.